Looking up billing plans, creating an API key and handling compliance submissions are account tasks that Claude can reach through named tools. Plans are covered by `billing_plans_list` and `billing_plans_get`, and keys by `api_keys_create`. Compliance work is covered by `compliance_requirements`, `compliance_identities_list`, `compliance_submissions_create` and `compliance_submissions_resupply`. These seven tools are part of Bird, the Claude marketplace plugin for email, SMS, WhatsApp and calls.